**Adding a short assistant greeting after the compaction block**

Q: When I restart a Claude API message thread from a compaction summary, I'd like Claude's turn to read "Picking up where we left off." Can that text sit beside the block in the final message?

A: Leave it out. On a message thread using threshold compaction (beta, the `compact_20260112` edit), the `compaction` block holding the summary belongs in an `assistant` message with nothing ahead of it, and the request must not end on an `assistant` message carrying anything other than that block. Break either rule and the API might answer normally without storing the request, so your next continue request gets a 404 error. This `messages` value is safe:

```json
"messages": [
  {
    "role": "assistant",
    "content": [
      { "type": "compaction", "content": "Summary of the conversation: the user is planning a database migration." }
    ]
  }
]
```

To keep recent turns, add them after that message and finish with a `user` message.